**Should a cheaper model be tried right away?**

Not as the opening move, if the eval loop's purpose is to cut a Claude app's cost. Caching health is examined first and a prompt audit comes second. Only then does a model × effort staircase walk begin. Afterward the prompt is climbed on the frozen model, a down-left re-probe follows, and a registered joint confirm ends the process. This is the lever search order of a cost-reduction hillclimb in `/claude-api hillclimb`; it applies when cost is the goal, not when cost is just a ceiling on the loop's own spend.